The Workspace data retention setting in the Claude Console lets an organization that uses zero data retention (ZDR) turn on 30-day data retention for a single Workspace. It exists only for organizations on the Claude API that use ZDR. An organization that already retains data for 30 days won't find this setting in its Console.